**Customer-owned storage looks fully self-serve. Is there ever a reason to loop in Anthropic before I assign the bucket?**

There are two, and both apply before you select the bucket in the Claude Console or attach it with the Admin API under Enterprise Frontier Safeguards (EFS, in beta).

The first is scale. Anthropic limits the number of buckets and the number of workspaces, so talk to your account team if you want more than one bucket or many workspaces. Past a limit, data doesn't arrive in your bucket, and the Console displays no error.

The second concerns only Claude Models on Google Cloud (Anthropic managed). If your organization uses Legacy Zero Data Retention there, Sealed Safety Data might go to Anthropic-managed storage at first.